**Q: How do I get Claude to narrate what it's doing in an agent loop?**

Request progress updates through the `display` field of the `thinking` parameter. On the Claude API this is a beta: set `display` to `"updates"` and send the header `thinking-display-updates-2026-08-18`. With that setting, a `thinking` block that carries text is a progress update, which you can show to the user. In the Python SDK, assuming `tools` and `messages` are already defined:

```python
client = anthropic.Anthropic()

response = client.beta.messages.create(
    model="claude-opus-5-6",
    max_tokens=16000,
    betas=["thinking-display-updates-2026-08-18"],
    tools=tools,
    messages=messages,
    thinking={"type": "adaptive", "display": "updates"},
)

for block in response.content:
    if block.type == "thinking" and block.thinking:
        print(f"[update] {block.thinking}")
```

The check on `block.thinking` skips blocks that have no text.